**Q:** We already hold a key from our parent organization. Can I use it to pull cost by project tag for our Claude Enterprise org, and save asking anyone for a new one?

**A:** No. A parent organization's key can't report by project tag. To group usage and cost by project tag (a label such as `cost_code` on a claude.ai project) in the Usage and Cost Analytics API, you need an Analytics API key with the `read:analytics` scope. Your organization's primary owner turns on the Analytics API and then creates that key, so the request goes to them. With the Python SDK, put the key in the `ANTHROPIC_API_KEY` environment variable. These reports are in beta and are available only to Claude Enterprise organizations.